**What the server does with a workflow**

A workflow run is what results when the server executes a workflow, the multi-agent program written by a Claude Managed Agents agent (beta). Execution happens in the background, so the authoring agent can carry on with other work or end its turn. Developers have two places to look. Run events arrive on the session's event stream, and each agent taking part in the run works in a session thread that can be listed, read and streamed. Runs depend on the `multiagent_20261001` type, which isn't available on Amazon Bedrock.